The Compliance API, once set up, provides the change record for a Claude organization's IP allowlist. Its Activity Feed logs each range added or removed by a request, such as a write through the beta Admin API endpoints. A Claude Console organization that hasn't set up the Compliance API has no record of who changed the list. The system that reads the feed is itself exposed: a write to the allowlist can block it, so raise an alert whenever it receives a 403.